A museum wants captions for 4,000 digitized catalog records. The developer's first version has one frontier Claude model plan the groupings and then write every caption itself, and the repetitive writing consumes nearly all of the tokens.

The orchestrator-worker pattern on Claude Platform fits this shape of job. It is one of two common multimodel strategies, which pair a lower-cost model with a frontier model. Here an orchestrator model delegates bulk work to lower-cost worker models.

In the museum project, the orchestrator hands batches of records to the workers, and the workers write the captions. The high-volume part moves to the cheaper models, so most tokens are billed at the lower rate. Claude Haiku 5.5 is a candidate for the worker role, since it has the lowest latency and price and subagent tasks are among its example uses.